A developer building a Model Context Protocol (MCP) server may want users to watch a slow tool at work, with a progress bar that advances, status messages that change and detailed logs that arrive before the result does. The MCP feature that provides this live feedback is logging and progress notifications. They are sent during the operation itself, so users understand what the tool is doing instead of wondering whether something has broken.